Claude Sonnet 5's system card lives on Anthropic's website at https://www.anthropic.com/claude-sonnet-5-system-card. It reports the safety evaluations of the model and the deployment decisions made for it. The card should not be confused with the similarly named system prompt page in the Claude Platform release notes, which shows the prompt that Claude Sonnet 5 uses on claude.ai and the Claude apps. The card's subject is the model identified as `claude-sonnet-5` on the Claude API, a legacy model that was released on June 30, 2026.